A key audit that queries the Claude Admin API one workspace at a time misses organization-scoped keys, which are the keys that can work in several workspaces. Querying the default workspace does not surface them either, as that request yields just the keys scoped to the default workspace. To see all the Developer API keys a credential is able to list, make the call without `workspace_id`, as in this Python example:

```python
client = anthropic.Anthropic()

for api_key in client.organization.api_keys.list(limit=10):
    print(f"{api_key.id}: {api_key.name} ({api_key.status})")
```